# Getting the bytes of an upload to a scanner

A manufacturer wants to run its malware scanner over files that engineers upload to Claude. The handler reads a data field on every request and crashes when the field is missing.

Inference hooks let a Claude Enterprise organization's AI security server allow or deny uploads through file checks (beta). Each file frame has a `file.content` object in one of two shapes. With `type` `base64`, `data` holds the whole file as the upload route received it, in padded base64 (RFC 4648 section 4). With `type` `not_sent`, a `reason` explains the absence.

```python
import base64

content = frame["file"]["content"]
if content["type"] == "base64":
    raw = base64.b64decode(content["data"])
elif content["type"] == "not_sent":
    reason = content["reason"]
```

`not_enabled` means the organization hasn't turned content on, which an Owner does with **Send file content**. `not_supported` means the upload route doesn't send content. `null` means neither explanation fits.